SEP-1699, a Model Context Protocol proposal created on 2025-10-22, sets a requirement for the start of every server-sent events (SSE) stream on the Streamable HTTP transport. The server MUST immediately send an SSE event made up of an `id` and an empty `data` string. That first event primes the client: if it needs to reconnect, it can supply the event ID as the `Last-Event-ID`. The proposal is Final and historical, so the current MCP specification is authoritative.